**`/v1/agents`: ZDR or HIPAA eligible?**

Neither, with one exception on the ZDR side. `/v1/agents` is one of three endpoints that share the data handling status of Claude Managed Agents (in beta):

```
/v1/agents
/v1/sessions
/v1/environments
```

For HIPAA, all three are not eligible, and that status applies to every Managed Agents sub-feature. For Zero Data Retention (ZDR), they are also not eligible, except for self-hosted Managed Agents under Legacy ZDR, where you store the data yourself. The reason is that Managed Agents is stateful: sessions keep conversation history, sandbox state, and outputs server-side, and transcripts persist until you delete them.